Every Claude request from a product-description tool for florists already names the florist's user profile in a header, and the developer considers the billing question closed. An API key may be set in the same process as the florists' tokens.

Under Linked billing (Claude Platform OAuth, in beta), the `anthropic-user-profile-id` header isn't enough by itself. If a request goes out with the API key and carries only that header, Anthropic bills the developer. The result is the same as for a request carrying neither the header nor a billing policy.

The missing piece is `billing_policy` with `bill_to: "user_profile"`, sent together with the profile header and the `user-profiles-billing-2026-10-01` beta header. With those in place, a request that leaves with the key either fails or bills the florist that the header names.